`context_window` in the Claude API's legacy Messages usage report (`GET /v1/organizations/usage_report/messages`) sorts requests into two classes, `"0-200k"` and `"200k-1M"`. These values are labels, not literal ranges. The report compares a request's prompt size with the long-context boundary of that request's model, the same boundary that billing uses. If a model's boundary is below 200k, a request whose prompt exceeds the boundary is reported under `200k-1M`, and a `0-200k` filter does not return it.